**At what point does my server get a say on uploaded files?**

*Chatty question, sorry! Is the file already saved, or already in front of Claude, by the time Inference hooks calls us? And will the Test connection button exercise that path?*

You get a say earlier than that. When a member uploads a file covered by a file check, Anthropic sends your AI security server a file frame before the file is stored or reaches Claude. A single verdict decides that upload. The frame uses the endpoint, headers, and signature of the other frames.

**Test connection** won't help, because it doesn't send a file frame. Also note the prerequisites: Inference hooks is limited to Claude Enterprise organizations, file checks are in beta, and only organizations with **Check files** turned on receive file frames.